**Q: After pulling a company's three statements, I check that balance sheet cash matches ending cash on the cash flow statement. The skill expects that too, doesn't it?**

Yes, and it adds a second check. The data extraction checklist in the SEC filings reference of Anthropic's 3-statement-model skill (model-builder plugin, anthropics/financial-services) has two tie-outs, meaning comparisons of figures across statements that must agree. Balance sheet Cash must equal the cash flow statement's Ending Cash, as you describe. Net Income on the income statement must also equal the Net Income that starts the cash flow statement. Both are verified for each year extracted, and the reference requires at least 3 years of history.